**Suggest alternative in a Claude Agent SDK `canUseTool` callback**

Suggest alternative is a response to a tool approval request that blocks the call while steering Claude toward what the user wants instead. The `canUseTool` callback (`can_use_tool` in Python) returns a deny result and puts guidance in its message. Claude reads the message and decides how to proceed based on that feedback. These Python lines inside the callback deny a `Bash` command that starts with `rm ` and propose archiving.

```python
if tool_name == "Bash" and input_data.get("command", "").startswith("rm "):
    return PermissionResultDeny(
        message="User doesn't want to delete files. They asked if you could compress them into an archive instead."
    )
```